A vendor-selection committee at a department store is drawing up a scorecard and wants to see what criteria another retailer used. Anthropic's case study lists three strengths behind Lotte Homeshopping's choice of Claude deployed through the messaging platform Sendbird. First came accuracy and judgment, since quality assurance work demands both when reviewing documentation and product specifications, and the case study says Claude consistently showed the required precision. Second was access management: the solution handled partner access controls while ensuring complete data validation for each product, a critical requirement of the company's security framework. Third was scalability, with clear pathways to expand AI services as the implementation grew across departments.